The Graphing Calculator plugin for Claude is not limited to one formula per picture or to flat plots. Its marketplace listing states two further abilities. First, several formulas can share a single graph, so they appear together in one drawing. Second, a formula written in the variables x and y can be drawn as a surface in 3D.